**How much of an old task does the search expose?**

*When Claude searches my earlier sessions in Claude Desktop on third-party (3P), does it see just messages, or also commands and outputs?*

It reads what you and Claude wrote, the names of attached files, text that you added to a message (such as pasted text), and the names of the tools Claude used with the paths of their files. It doesn't get the tools' results.

In Claude Desktop 20.24353.0 or later, Claude also gets the tools' input, such as commands and the text of files that Claude wrote. The app masks some passwords and keys in that input, but not all of them. What Claude reads becomes part of the conversation and goes to your inference provider.